**Access is fixed on the server, but the agent still has no token**

Imagine an administrator grants an agent the access it was missing on an authorization server, moments after that server refused it. Another message to the Claude Managed Agents session is the way to try again, yet Anthropic may still be backing off from the refusal, a wait that covers brand-new sessions too. Replacing the `wag` credential requests a token at once. This behavior is part of workload authorization grants, a beta feature.